**`tag_value_not_on_list` and `too_many_listed_tag_values`**

Both codes are `400` errors from the Claude Admin API's project tags beta, and both can come from a tag key that takes only values on its list. `tag_value_not_on_list` says that the value you sent isn't active on the list: add it, or have an owner restore it if it's archived. `too_many_listed_tag_values` says that the list is at its limit on active values; an owner can archive values in claude.ai.